The LSEG Financial Analytics Plugin's `/analyze-option-vol` command asks for the underlying asset in one of three identifier formats, chosen by asset class. Equities and indices use RIC format, as in "VOD.L@RIC" or ".SPX@RIC". Futures use RICROOT format, as in "ES@RICROOT" or "CL@RICROOT". FX underlyings are given as an ISO currency pair, such as "EURUSD" or "USDJPY".